**Working around auto mode denials behind a proxy**

If Claude Code's auto mode is denying actions because an LLM gateway or proxy blocks the server's review, move to Manual mode for the time being. Manual mode asks before most actions, and a `-p` run or other session that can't prompt has no way to ask, so give it allow rules covering what Claude should do. These are stopgaps. The lasting repair is for the gateway's operator to forward both the review request and its results, which is what server-side classifier review needs.